"Apply the change with no gap" is the procedure to choose when a single Docker Compose host has to keep serving through an upgrade of an MCP tunnel in Claude Enterprise. Every other situation uses the regular procedure for applying a change. Kubernetes installs have one more duty at this step: use the new release's chart version and digest, and record them, because later changes to the install need both values.